Advisor and fallback settings are the places to search for leftover Sonnet model names when `claude-sonnet-5-6` gives way to `claude-opus-5-6`; any Sonnet model found there must be replaced. The data retention requirement needs checking too. Effort defaults won't shift, since `medium` applies before and after, and Messages API settings for tool choice and thinking carry over. What does rise, going from Claude Sonnet 5.6 to Claude Opus 5.6, is the input and output pricing.